T. Rowe Price is a global investment management firm. On September 10, 2026, it and Anthropic jointly announced that Claude was being expanded across the firm's investment organization. The announcement covered the portfolio managers and analysts who carry out the firm's research, as well as the developers who build its investment tools. The products involved were Claude, Claude Cowork and Claude Code.